A student who organizes his Property study group suspects that a few of his rule cards are clumsily worded, and he wants to see the whole set at once instead of being quizzed one card at a time. The `--review` mode of the flashcards skill, in the law-student plugin of Anthropic's claude-for-legal repository, is built for browsing:

```
/law-student:flashcards Property --review
```

It shows all cards in the subject, grouped by bucket, the stage each card has reached: new, learning, review or mastered. The skill describes this view as useful for two jobs, scanning what is in the deck and manually adjusting card content. He can read through the groups, see what the deck covers and fix the wording of a question or rule by hand.